Two months ago, Lars silenced a Messages API error in his invoice-processing agent by choosing to have Claude's earlier reasoning discarded. The agent runs on Claude Sonnet 5.5 under an account created after August 31, 2026. Now his finance colleague asks why output token usage has climbed.

The setting he chose is a likely cause. Under preserved thinking, the API returns an error when the system prompt, tools, or messages before a thinking block (an encrypted reasoning record) were modified. Developers can opt in to drop the affected blocks, but doing so can significantly increase output tokens. Anthropic intends it as a stopgap during an integration update, not as a long-term setting.

Lars should stop rewriting earlier turns. Compaction (beta) replaces client-side compaction, and mid-conversation tool changes (beta) add or remove tools without editing earlier turns.